No free run is spent and no usage credits are billed when Claude Code turns down an ultrareview for size. The check happens ahead of the cloud session that would perform the review. It compares your branch with the base branch, counting staged and uncommitted work too, against the ultrareview size limits. Both entry points, `/code-review ultra` and the `claude ultrareview` subcommand, apply it, and an oversized diff gets the message `Diff is too large for ultrareview`.